Six follow-up projects await a developer who has grown comfortable with a voice assistant built on ElevenLabs and Claude. They cover meetings, language practice, storytelling, coding, home control and journaling, under the names Meeting Note-Taker, Language Learning Tutor, Interactive Storyteller, Hands-Free Coding Assistant, Voice-Activated Smart Home and Personal Voice Journal. All of them are suggested in the README of the ElevenLabs <> Claude cookbook, located at `third_party/ElevenLabs` in Anthropic's claude-cookbooks repository.